The owner of a flower shop wants to sign off personally on every bulk order that her purchasing agent places, but doesn't want to be asked each time it checks stock. Both actions are custom tools in Claude Managed Agents, and the shop's application runs them.

Permission policies, added to custom tools on December 9, 2026, handle the split. For the ordering tool, `always_ask` lets her approve each call herself. For the stock tool, `auto` has the server check each call.

The application still has a job under either policy: it must run only the custom tool calls that are allowed. Code that executes every call it receives needs that check added. API responses also began to show `always_allow` on custom tools with no policy, so `ant` CLI users update `ant` before their next `ant apply`.